**Q: Last step of setup, I clicked Launch Claude Tag and got "Couldn't turn on personal connectors in channels. Try again." Did it launch with just that part missing?**

No, the launch didn't finish. Although the message mentions only personal connectors, it means the **Launch Claude Tag** step as a whole did not complete. Click **Launch Claude Tag** again. Finishing this step matters because Claude Tag isn't turned on until it completes. If someone mentions `@Claude` in a Slack channel before then, they get a notice that starts "Claude isn't on in this channel yet."